Developers whose Zoom REST API integration is failing can run a short set of checks before starting deep debugging, so that common failures surface quickly. The partner-built Zoom plugin in Anthropic's knowledge-work-plugins repository on GitHub provides those checks in `skills/rest-api/RUNBOOK.md`, titled "REST API 5-Minute Preflight Runbook". A skill does not need such a file to be valid. By the runbook's own account, the agent-skill standard entrypoint is `SKILL.md`, and a runbook is an operational convention that is recommended rather than required.